**Q: I'm fairly new to the Anthropic Terraform provider. Our telemetry destination, the OTLP/HTTP endpoint that gets our exported spans, now shows as disabled. Is there a way to tell whether somebody turned it off or whether the API did it?**

Yes, check `state.disabled.reason` on the `anthropic_telemetry_destination` resource. That attribute records whether a caller or the API disabled the destination. When the API was responsible, it also records why.

The attribute is read-only, like the rest of `state`, so you can inspect it but can't set it in your configuration. To enable a destination again after the API disables it, use the Console or the API. For more detail on failed deliveries, `delivery_health.traces.last_error` describes the most recent one.